Anthropic sometimes prepares a self-managed seat tier (a set of allowed models and spend limits) for a Claude for government organization and leaves it for the owner to check. The owner starts with **Review seat tiers** and then has two choices: accept the settings with **Keep these values**, or change them in the **Edit** form and confirm with **Save**. The organization admin portal announces such a tier with a banner whose text starts **Anthropic has provided default seat tiers**.